**Spotting an unfinished block in a paused Claude stream**

Code that reads raw stream events gets no populated `incomplete_content` list, so it has to keep an unfinished block out of `content` itself. The SDK's streaming helpers do this sorting, shifting such a block out of `content` and into `incomplete_content`. In Resumable Messages (beta, Claude API), the signal is on the event that closes the block, `content_block_stop`, in its `incomplete` field:

```json
{"type": "content_block_stop", "index": 1, "incomplete": true}
```